**One request that changes the model and the reply mode**

Say a request to the Claude Tag API (beta, Claude Enterprise organizations only) changes both `model` and `reply_mode` on a Slack channel. The Activity Feed doesn't use those two names in the `updated_fields` of `ccr_agent_updated`. The model change is reported as `default_model`, and the reply mode change is reported as two names together, `self_sleep` and `wake_level`, whatever the change was. Had the request changed `environment_id` too, the feed's name for it would be `default_environment_id`.